**Does Claude Desktop support the 5.6 models yet? We reach Claude through our cloud provider, and a few people on my team want to switch to the new Sonnet.**

Yes. Claude Desktop v19.39161.7, released on December 21, 2026, added support for both Claude Opus 5.6 and Claude Sonnet 5.6. Your setup is a third-party (3P) deployment, where the app uses a provider such as Amazon Bedrock, Vertex AI or Foundry, and one piece of advice applied specifically to those deployments. Claude Sonnet 5.6 worked best there with v19.39161.7, so the recommended order was to update the computers first and let people choose that model afterward. Check which version your team's computers run before anyone picks Claude Sonnet 5.6.